A backend developer at a publishing company stored the ID of a large job she sent to Claude last night, and this morning she wants to look at that job's record without resubmitting anything. The Claude API has an endpoint for this, Retrieve a Message Batch, listed in the beta API reference. It is an HTTP **GET** on `/v1/messages/batches/{message_batch_id}`, where the placeholder is replaced with the ID she saved. A successful call answers with a `BetaMessageBatch` object that describes that one batch.

```bash
curl https://api.anthropic.com/v1/messages/batches/$MESSAGE_BATCH_ID \
    -H 'anthropic-version: 2026-10-21' \
    -H "Authorization: Bearer $ANTHROPIC_API_KEY"
```

The object she receives is the batch's description. To read the results themselves, she makes a second request to the address in the response's `results_url` field.